A graphic designer preparing slides for a nonprofit's board wants them to match the dashboard the board already views, and she needs its exact page, card and lettering shades. That dashboard was made with the build-dashboard skill (`/build-dashboard`) from Anthropic's Data Analyst plugin in the anthropics/knowledge-work-plugins repository, whose CSS has three background layers and three text colors:

```css
--bg-primary: #f8f9fa;
--bg-card: #ffffff;
--bg-header: #1a1a2e;

--text-primary: #212529;
--text-secondary: #6c757d;
--text-on-dark: #ffffff;
```

The page sits on `--bg-primary` (#f8f9fa), cards are white through `--bg-card` (#ffffff), and the dark header uses `--bg-header` (#1a1a2e). Body text takes `--text-primary` (#212529), KPI card labels and table headers take `--text-secondary` (#6c757d), and lettering on the header takes `--text-on-dark` (#ffffff). Copying those six hex values gives her the same shades.